Following a key rotation, Yuki wants three answers: when Anthropic last retrieved her identity provider's keys, when it will try again, and whether recent attempts have failed. She manages cloud operations for a small startup.

All three are in the `poll_status` block of the `anthropic_federation_issuer` data source, from the public-beta Anthropic Terraform provider. The block describes Anthropic's polling of the issuer's JSON Web Key Set (JWKS).

```hcl
data "anthropic_federation_issuer" "main" {
  federation_issuer_id = var.federation_issuer_id
}

output "poll_status" {
  value = data.anthropic_federation_issuer.main.poll_status
}
```

`last_fetched_at` (String) records when the last successful fetch completed. `next_poll_at` (String) says when the next fetch is scheduled, and it is null if polling is paused. `consecutive_failures` (Number) counts consecutive fetch failures since the last success. The whole block can be null, typically for inline-key issuers, when status is temporarily unavailable, or before polling has started.